Ten runs of the same agent on Claude Managed Agents (beta) call for ten sessions but only one agent. That agent is created up front, and later work refers to it by ID and does not define it again. The pattern is required on this Anthropic-hosted surface, and its shorthand is Agent (once) → Session (every run). The `/claude-api managed-agents-onboard` subcommand of the `claude-api` skill covers it during setup.